**Telling the Claude API which key to revoke**

To say which API key should be turned off for good, a caller puts that key's ID into the URL. IDs in the Claude API reference's example take the form `apikey_01BcDeFgHjKmNpQrStUvWxYz`. Because revocation can't be reversed, the value has to name the intended key. On the beta Revoke API Key endpoint this string is the single path parameter, and its name is `api_key_id`:

```
POST /v1/organizations/api_keys/{api_key_id}/revoke
```